**Q: Our team has used fancier search tools before. Does the Legal Builder Hub's skill search use fuzzy matching?**

It doesn't. The registry-browser skill in Anthropic's Legal Builder Hub plugin (anthropics/claude-for-legal) matches your query against skill names and descriptions with simple keyword matching. The skill gives its reasoning directly: "Simple keyword match is fine — these are small enough that fuzzy search is overkill." There is also a second way to look around. When a registry organizes its skills by category, registry-browser lets you browse by category as well. That option depends on the registry being arranged that way.